Two sets of keys and two provisioning steps belong in the plan when a project needs per-event Claude records alongside usage and cost aggregates. The aggregates come from the Claude Enterprise Analytics API or the Claude Code Analytics API. The per-event records come from Anthropic's Compliance API. These API families use different keys and are provisioned separately, so a finished analytics setup still leaves the Compliance API to be provisioned.